**Our deploy dashboard labels `last_sync_read_sha` as "commit in production". A colleague says that's wrong. Who's right?**

Your colleague is. On a marketplace object in the Claude Enterprise Plugins API, `last_sync_read_sha` is the commit that the last synchronization read from the repository, for example `9fceb02d0ae598e95dc970b74767f19372d61af8`. It is not necessarily the commit that the served plugin versions came from, so members may be using versions that came from a different commit. "Last commit read" would be an accurate label.

The dashboard should also cope with a missing value, because the field is `null` for a marketplace that is not synchronized. For the version members are served, read each plugin's `served_version_id`.